**Did MCP tasks, as first proposed, break older servers?**

No. SEP-1686, the Model Context Protocol (MCP) proposal created 2025-10-20 that added tasks (requests whose results a client can fetch later by task ID), stated that it introduced no backward incompatibilities. It gave four guarantees. Existing requests work identically whether or not they carry task metadata. A server that doesn't understand tasks processes the request normally. Protocol version negotiation is not required, and capability declarations are not needed either. These guarantees describe the design as accepted. SEP-1686 is preserved as a historical record of the experimental `2025-11-25` feature and omits later changes, so check the current specification before relying on them in an implementation.